At 14 days and again at 3 days before a comment deadline, an item whose filing decision is still "undecided" triggers a reminder in Anthropic's regulatory-legal plugin, published in the claude-for-legal GitHub repository. The 3-day reminder differs from the earlier one in being sent with elevated urgency. This schedule is among the notification rules of the `comments` skill, which tracks open comment periods on notices of proposed rulemaking (NPRMs) and records decisions on them.